Leila trains new sales development reps, and she wants a cheat sheet of the tools they will see when prospecting through Claude with Onfire, the AI revenue-intelligence connector for technical-buyer sales. She needs the exact names, since reps get confused by approximations. For prospecting, research and enrichment, the Onfire connector for Claude includes these tools:

```
ai_prospecting
ai_prospecting_field_glossary
account_research
contact_data_enrichment
deanonymize_emails
match_person
match_company
detect_warm_intros
```

These sit alongside Onfire's stated uses: ranking buyers and champions with AI prospecting, enriching contacts with verified emails and phones, and building account research briefs. Leila copies the eight names into her onboarding document exactly as Onfire lists them, underscores included, so that new reps recognize each tool when it appears.